**`ThreadPoolExecutor(max_workers=MAX_CONCURRENT)` serves both waves**

`ThreadPoolExecutor(max_workers=MAX_CONCURRENT)` is opened once per Workflow tool call in Anthropic's Python orchestration mode example for the Claude API, with `MAX_CONCURRENT` set to 10. It first maps the subtask prompts and collects all results; only then does it map the verification prompts, one per subtask. N accepted subtasks mean N subtask prompts and N verifier prompts, which multiplies token usage. The PHP port runs sequentially and ignores the limit.

```python
with concurrent.futures.ThreadPoolExecutor(max_workers=MAX_CONCURRENT) as pool:
    results = list(pool.map(run_one, subtasks))
    verify_prompts = [
        verify_prompt_for(task, result) for task, result in zip(subtasks, results)
    ]
    verdicts = list(pool.map(run_one, verify_prompts))
```